Beta Service is the status of Claude Platform OAuth, under which Linked billing issues an OAuth access token for each linked customer. The term means prerelease software. It is provided under your agreement with Anthropic, for example the Commercial Terms of Service, together with the Service Specific Terms. While the beta lasts, endpoints, parameters and behavior are all subject to change, and the service might not be suitable for production use.